**`inject(...)` and its three arguments for non-SDK Claude API calls**

`inject`, called on `W3CTraceContextPropagator.getInstance()`, puts the active span's trace context into the headers of an outgoing request. It applies to Java code that calls the Claude API over raw HTTP or with a client other than the Anthropic SDK and wants API spans connected to its own OpenTelemetry traces. The arguments are the current context, the request builder, and the method reference that sets a header:

```java
W3CTraceContextPropagator.getInstance().inject(Context.current(), requestBuilder, HttpRequest.Builder::header)
```